**Which tools let an agent use its memory store?**

Memory in Claude Managed Agents (beta) is made of files, so an agent that should check and update a memory store needs file tools. Those come with the built-in agent toolset, whose type string is `agent_toolset_20260401`. Supply it when defining the agent in Python:

```python
agent = client.beta.agents.create(
    name="Personal Shopper",
    model="claude-sonnet-4-6",
    system="Remember what you learn about the customer for future visits.",
    tools=[
        {
            "type": "agent_toolset_20260401",
            "default_config": {
                "enabled": True,
                "permission_policy": {"type": "always_allow"},
            },
        }
    ],
)
```